**Comparison: What Entity-Level Controls Mean When They Work and When They Fail**

The finance plugin in Anthropic's knowledge-work-plugins repository includes an audit-support skill for SOX 404 compliance work. Among the organization-wide controls that it calls entity-level controls are fraud risk assessment and anti-fraud programs, a whistleblower or ethics hotline, and management monitoring of control effectiveness. The skill gives such controls a limited role when they work and considerable weight when they fail.

**When they work.** The benefit has a ceiling. According to the skill, entity-level controls can mitigate but typically cannot replace process-level controls, meaning the controls that sit inside an individual process. A company that runs an ethics hotline and an anti-fraud program, and whose management monitors how well controls perform, would typically still need its process-level controls in place.

**When they fail.** The consequence can be severe. The skill states that ineffective entity-level controls are strong indicators of a material weakness, and it singles out audit committee oversight and tone at the top as the cases where this especially holds. A material weakness, in the skill's definition, is a deficiency or combination of deficiencies such that there is a reasonable possibility that a material misstatement of the financial statements will not be prevented or detected on a timely basis.

**The difference.** Sound entity-level controls typically do not stand in for process-level controls, while unsound ones point strongly toward a material weakness. The skill's term is "strong indicators", which is evidence for an evaluation and not an automatic finding. The skill offers no audit or legal advice, and it notes that auditors ultimately assess materiality in context.